**Q: If I tell Claude Fable 5 to quit writing null checks everywhere, won't it also stop validating the form data that really needs it?**

Say where validation belongs, and the prompt protects that case. The dividing line is the system boundary, the point where data enters from outside, such as user input and external APIs. Your form data is user input, so it stays validated. Inside the boundary, Claude Fable 5 is told to rely on the guarantees of internal code and the framework:

```text
Don't add error handling, fallbacks, or validation for scenarios that cannot happen. Trust internal code and framework guarantees. Only validate at system boundaries (user input, external APIs). Don't use feature flags or backwards-compatibility shims when you can just change the code.
```

The final sentence is conditional: flags and shims are ruled out when a direct code change is possible.